**Q: I'm writing the request that tells Claude Tag to file tickets from our call transcripts. Anything to check first? We have a few boards.**

Check two things. First, confirm that the tracker connection Claude Tag has in that particular channel is able to create tickets. Include ticket filing in your request only if it can.

Second, since you have several boards, state which one the tickets belong on. Naming the board is needed whenever there is more than one. Send the request once in the project channel where the recorder posts, as a standing responsibility, and Claude applies it to each later transcript that it picks up.